**Q: In listener-creator's urgency example, how much of my email goes to the model, and what comes back?**

The urgency-detection example in the listener-creator skill, from Anthropic's Email Agent Demo, sends the subject and the first 500 characters of the body to `context.callAgent()`, the AI analysis method. It requires a boolean `isUrgent` and a string `reason` in return.

```typescript
const analysis = await context.callAgent<{ isUrgent: boolean; reason: string }>({
  prompt: `Analyze if this email is urgent:
Subject: ${email.subject}
Body: ${email.body.substring(0, 500)}

Is this email urgent or time-sensitive? Consider context, not just keywords.`,

  schema: {
    type: "object",
    properties: {
      isUrgent: { type: "boolean" },
      reason: { type: "string" }
    },
    required: ["isUrgent", "reason"]
  },
  model: "haiku" // Fast and cost-effective
});
```

The example picks `"haiku"`, which the skill describes as fast and cost-effective.